**Q: What does adopting MCP actually buy an AI system? And does any of it carry over to the Claude API?**

The Model Context Protocol (MCP) is an open protocol for supplying context to large language models, and two benefits stand out. First, an AI system can access external resources in a standardized manner. Second, it can maintain consistent context from one interaction to the next.

On the Claude API, the MCP connector is the feature that brings this in. It lets MCP-compatible tools and services integrate through the API by connecting to MCP servers straight from the Messages API. The connector is available in beta.